A web tool that stays available after an administrator restricted it to one part of Claude Desktop on third-party (3P) can point to an old client. Claude Desktop before 19.9903.0 ignores `disabledBuiltinTools` objects that carry `surfaces`, which is why devices should be updated before such entries are added. Claude Code 2.1.358 and earlier, run in a terminal by developers signed in to the Enterprise Admin Console organization, ignore those objects too. To cover these terminals, list the plain name, such as `"WebSearch"`, and accept that it removes the tool from every part of the app.